Each Claude model in a Microsoft Foundry resource is deployed under a deployment name, and the Claude Code CLI must send a model name that matches one of them. When it sends a name with no counterpart, the user can either switch the set or pinned model to a deployment that already exists or create the one that is absent. An error that can come from this situation reads `The model <model> is not available on your foundry deployment`.